**A script that died halfway through**

Oluwaseun maintains an agent for a university IT desk. The model wrote a script to file twelve tickets through a Model Context Protocol (MCP) server, and it crashed on the eighth. His app swallowed the error and returned nothing, so the model could not fix its code and nobody learned that seven tickets already existed.

The agent uses MCP programmatic tool calling (code mode), in which model-written code runs in a sandbox and the model sees only what the sandbox returns. When an uncaught error terminates a script, the host should surface that error as the script's result so the model can self-correct.

Responsibility for the completed work lies with the model: it must report any partial side effects already committed, which here means the seven filed tickets. Oluwaseun's change is to pass the error back in place of an empty result.